Logs from a résumé-polishing platform show a `503` from last week's attempt to disconnect a staffing agency, and the agency has since reconnected on purpose.

In Linked billing (Claude Platform OAuth, beta), a `503` from `POST /v1/user_profiles/{id}/unlink` means it might have ended only some connections. Send a revocation request to `auth.claude.com` for each `connection_id` you had stored before the failed request. That works at any time, ends what's left, and doesn't touch a connection the customer made since. In Python, with your app's client assertion JWT in a file:

```python
import os
from pathlib import Path

import httpx2  # comes with the Anthropic SDK

stored_ids = ["ocon_01HV9Z"]  # stored before the failed request
assertion_file = Path(os.environ["CLIENT_ASSERTION_FILE"])

for connection_id in stored_ids:
    response = httpx2.post(
        "https://auth.claude.com/v1/oauth/revoke",
        json={
            "connection_id": connection_id,
            "client_id": "clid_01ABcDeFgHiJkLmNoPqRsTuV",
            "client_assertion_type": "urn:ietf:params:oauth:client-assertion-type:jwt-bearer",
            "client_assertion": assertion_file.read_text().strip(),
        },
        timeout=10,
    )
    if not response.is_success:
        raise RuntimeError(f"Revoke failed: {response.status_code} {response.text}")
    print(response.json()["revoked_connection_ids"])
```

The agency's new connection stays active.